**How to build a carousel widget with the `build-mcp-app` template**

A carousel presents several items, such as product picks or search results, in a horizontal scroll rail with actions. These steps follow the widget-templates reference of the `build-mcp-app` skill in the mcp-server-dev plugin (anthropics/claude-plugins-official), which covers MCP app widgets shown inline in chat and lists the carousel patterns below as ones that tested well.

**1. Lay out the rail.** The container is a flex row that scrolls horizontally with its scrollbar hidden, and each card has a fixed width.

```html
<style>
  .rail { display: flex; gap: 10px; overflow-x: auto; padding: 12px; scrollbar-width: none; }
  .rail::-webkit-scrollbar { display: none; }
  .card { flex: 0 0 220px; border: 1px solid #ddd; border-radius: 6px; padding: 10px; }
  .note { font-size: 12px; color: #666; border-left: 3px solid orange; padding: 2px 8px; margin: 8px 0; }
</style>
<div class="rail" id="rail"></div>
```

**2. Choose the layout from the item count.** When `items.length === 1`, show a detail/PDP (product detail page) layout. With more than one item, show the carousel. Make this decision in the widget's JavaScript and keep the tool schema flat.

**3. Show Claude's reasoning on each card.** Give every item a `note` field and render it as a small callout, styled by the `.note` class above. Users then get the "why" inline, on the card it explains.

**4. Leave out the navigation chevrons.** Users know how to scroll, so arrow controls are unnecessary.

**5. Reset the scroll position instead of snapping.** The CSS property `scroll-snap-type` can make the first render sit a few pixels off flush. Omit it and set `scrollLeft = 0` after rendering.